**Rewind picker and "Not responding" spinner in Claude Code for VS Code**

The rewind picker was added to the Claude Code VS Code extension in version 2.1.83 on March 25, 2026. It could be navigated by keyboard and was opened by pressing Esc twice or by running `/rewind`. The "Not responding" indicator came in the same release: the extension's spinner turned red and showed that text when the backend had not responded for 60 seconds.